**Why an email is missing from a cost row**

Three cases leave a row of the per-user cost report without an email. The account may have been deleted. The row may belong to a system-minted service account, where no mailbox exists and `name` is the field to inspect. Or the address of a user who is no longer a member may have been withheld. Leaving the organization does not usually remove it, as most former members keep theirs. Code reading `/v1/organizations/analytics/user_cost_report`, a legacy Claude Enterprise endpoint, should treat `actor.email_address` as nullable.